**Q: Is it fine to drop my key into `main.go` while hacking locally? I'll clean it up later, promise.**

Skip it, because the cleaner route is also shorter. For local development with the Claude API Go SDK, the preferred client is the no-argument one, and the key should not be hardcoded:

```go
client := anthropic.NewClient()
```

It gets credentials from `ANTHROPIC_API_KEY`, `ANTHROPIC_AUTH_TOKEN` or an `ant auth login` profile.

An explicit option does exist, in the `github.com/anthropics/anthropic-sdk-go/v2/option` package, but it is meant only for cases where you must inject a specific key:

```go
client := anthropic.NewClient(
    option.WithAPIKey("your-api-key"),
)
```